One model on a podcast-transcript search tool's list came back as not found. The developer was checking each Claude model against Amazon Bedrock's `bedrock-mantle` endpoint and assumed a typo, yet production calls that model every day.

A missing result has a known explanation in the setup for zero data retention (ZDR) for end customers on Amazon Bedrock. The request "Check a model's effective mode and allowed modes", from AWS's data retention guide, exists only on `bedrock-mantle`, and Amazon Bedrock might offer the model only on the `bedrock-runtime` endpoint.

Put such a model on a list to test later. After the account's retention mode is set to `none`, which blocks any model that would store requests or responses, send the model a test request. An answer means that the account can use it with ZDR. A `ValidationException` about the retention mode means restoring the earlier mode and contacting your Anthropic account team.